An empty new thread and a 400 error can come from the same mistake on the Claude API. Both follow from starting a message thread with a summary block that has no summary in it. The API normally skips such a block silently, so the thread begins with no conversation history. Sending the `compact-2026-09-04` beta header turns the silent outcome into a rejected request. To avoid both, confirm that the `compaction` block from threshold compaction (beta, `compact_20260112` edit) has a `content` value other than `null` before sending the create request.